**Can Claude help me manage an Ultipa graph database?**

Yes, through the Ultipa listing in the Claude marketplace, found at claude.com/marketplace/plugins/ultipa. The listing says it lets you manage Ultipa Cloud instances from Claude and run GQL graph queries, algorithms, backups, and metrics there as well. So it reaches beyond querying: the same plugin covers looking after the instances that hold your graphs and watching how they perform. The listing page carries an "Add to Claude" link for adding it.